**What survives when an agent session runs out of budget**

Hitting the spend cap does not end a Claude Managed Agents (beta) session or discard its state. Both the sandbox and the history stay in place, exactly as they would for a session that is idle for another reason. The session simply pauses and becomes idle. To tell this pause apart from others, read the session's `stop_reason`, which has the value `budget_reached`.